**Decision guide: does "Zero Trust for AI Agents" match your question?**

Readers can check their needs against what the claude.com guide "Zero Trust for AI Agents" says about itself before committing to its listed 69-minute reading time.

*Are you deploying autonomous AI agents inside a company?* That is the setting the guide addresses. It presents a security framework, and its subject is the deployment of autonomous AI agents in the enterprise.

*Do you want to see Zero Trust applied to agents specifically?* Zero Trust is the security approach in the guide's title. The guide says it shows how to apply that approach to agentic deployments, that is, deployments of AI agents, and that it does so while addressing current threat vectors, the paths that attacks take.

*Are you building the basics?* By the guide's own account, its coverage starts with establishing secure foundational capabilities, and it uses a tiered framework, one organized in levels, for that work.

*Is your concern day-to-day defense?* The stated coverage extends to running defensive operations, at a speed that the guide ties to what autonomous threats demand.

The introduction puts the whole scope in one sentence: "In this guide, we'll show how to apply Zero Trust to agentic deployments while addressing current threat vectors — from establishing secure foundational capabilities through a tiered framework to running defensive operations at the speed autonomous threats demand."

The guide's address is https://claude.com/resources/guides/zero-trust-for-ai-agents.